**Replacing a nightly put-it-back script**

At a call center, Denise wants every agent to keep the troubleshooting plugin, but some agents uninstall it. Her workaround is a weekly walk around the floor to reinstall it by hand, and she has been planning a nightly script to do the same job.

Claude Desktop on 3P can enforce this itself. The plugin is deployed through `org-plugins/`, the system-wide directory that Claude Desktop loads organization plugins from, so Denise's administrator edits its manifest, `.claude-plugin/plugin.json`:

```json
{
  "name": "troubleshooting-guide",
  "version": "1.0.0",
  "description": "Support troubleshooting steps",
  "installationPreference": "required"
}
```

With `"required"`, the plugin installs automatically and the **Uninstall** option is hidden. If an agent's copy is removed, the plugin reinstalls at the next sync, which occurs when Claude Desktop launches or a session starts. The new value itself also takes effect at the next sync. The plugin is available in the Claude tab.